**History handling in the Python, TypeScript, and Ruby fallback middleware**

The client-side refusal fallback middleware (beta) in the Python, TypeScript, and Ruby Claude SDKs removes only the `fallback` blocks, which mark model handovers, from a history turn. After a fallback partway through a stream, the rest is your job. Before the turn's last `fallback` block, leave out thinking blocks, `connector_text`, every `tool_use`, and each `server_tool_use` with no result.